**The Use memory in sessions toggle**

**Use memory in sessions** is the toggle in **Settings > Your Claude** that a user of Claude Desktop on third-party (3P), where sessions run on the device, turns off to pause memory. A pause keeps the existing memory files, the notes Claude wrote about the user, but Claude neither reads nor updates them. In Claude Desktop 7.37095.0 or later, switching the toggle off brings up a question about how to turn off memory, and **Pause memory** is the answer to pick.